The Files and Skills APIs are two parts of the Claude API that manage resources belonging to the developer, each with a `POST` and a `GET` endpoint:

```
POST /v1/files
GET  /v1/files
POST /v1/skills
GET  /v1/skills
```

With the Files API, files are uploaded and managed so they can be used across multiple API calls. With the Skills API, custom agent skills are created and managed.